A customer who wants a record of the times Anthropic personnel read its retained Claude Code or Messages API content can go to its Anthropic account representative, who is able to set up a request. The customer must be eligible, and the offering applies on the Claude API and on Claude Platform on AWS. The feature being requested is named Access Transparency.